**Q: Astravue App in Claude: can I look at a task before changing it?**

Yes. The Astravue App's Claude marketplace listing says, "Interactive task and project views open inline for review before you act." Inline means that the view appears within the Claude conversation itself. The listing names two kinds of view, one for tasks and one for projects, describes them as interactive, and gives their purpose as review ahead of an action. This sits alongside another statement in the listing, that write actions are explicit and scoped to the work items you name.